**Q: I assumed that since my work email is on the claimed domain, I could just click "Bring what you can" and my Claude data would move over automatically. Isn't the email match enough?**

No, a matching email address doesn't cover it. In a Claude Enterprise domain claim, your organization's admin must first add you, with a seat in the organization, before you can bring data from your personal Claude account into the Enterprise workspace. Request the seat ahead of the claim deadline. Be aware, too, that "Bring what you can" isn't offered at all if your organization has turned on HIPAA readiness or customer-managed encryption keys (CMEK). In that case "Start fresh" is the only option.